**The rewind button in the Claude Code VS Code extension**

The rewind button appears when you hover over a message in the chat panel of the Claude Code VS Code extension. Clicking it offers options that include:

* **Rewind code to here** reverts file changes to before this message, within checkpointing's limitations, and keeps the whole conversation.
* **Fork session from here** starts a new branch of the conversation at this message and keeps the file changes.
* **Fork session and rewind code** starts a new conversation branch and reverts file changes to before this message.